Batch update, update and validate are the three operations named in the Data group of one presentation plugin's tools for Claude. The matching identifiers are `createSdkPresentationDataBatchUpdate`, `createSdkPresentationDataUpdate` and `createSdkPresentationDataValidate`. Together they account for three of the 24 tools shown on the Claude marketplace listing for the Zoho Show plugin.